In a browser-based coding tutor, text flows onto the screen and then stops for a while whenever Claude asks a stronger model for guidance. Students assume the page has frozen, and the developer suspects a dropped connection.

This silence is expected with the advisor tool (beta) on the Messages API. The advisor's work is a separate sub-inference that does not stream, so the stream of the executor, the model doing the main task, pauses while it runs. A `server_tool_use` block with `name: "advisor"` signals that the call is starting, and the pause begins when that block closes with `content_block_stop`. The tutor can show a waiting indicator at that point.

During the pause, the only traffic is standard SSE `ping` keepalives, emitted roughly every 30 seconds. Short advisor calls might show no pings at all, so the client shouldn't depend on seeing one.